A translational scientist finds that a generalist model misses the patient subgroups she suspects exist among lung cancer cases. The Owkin connector in Claude helps refine patient stratification, meaning the division of patients into subgroups. Its Pathology Explorer agent profiles 6 distinct cell types in H&E slides from TCGA, among them understudied populations such as neutrophils and eosinophils. Spatial organization analysis goes past simple counts to characterize structures and phenotypes of the tumor micro-environment (TME). She could begin with this prompt:

```
I'm looking for Lung Adenocarcinoma patients that might be resistant to immunotherapy. Are there cases with low immune infiltration in the TCGA cohort?
```

An Owkin platform account is required, and the integration is for Research Use Only.